A build engineer has a CI step in which Claude reviews each pull request. During an API hiccup the step keeps trying far longer than he likes, holding up the queue, and he wants it to fail quickly.

With the Python Agent SDK he can lower `CLAUDE_CODE_MAX_RETRIES`, the environment variable that sets the maximum number of API retries Claude Code makes. It defaults to `10` and is capped at `15`. Every retry receives a fresh `API_TIMEOUT_MS` window, the time an attempt may wait for response headers (default `600000` milliseconds), so the two values are worth tuning together.

```python
from claude_agent_sdk import ClaudeAgentOptions

options = ClaudeAgentOptions(
    env={
        "CLAUDE_CODE_MAX_RETRIES": "2",
        "API_TIMEOUT_MS": "120000",
    },
)
```

The cap of 15 is lifted only when `CLAUDE_CODE_RETRY_WATCHDOG` is set on Claude Code v2.1.199 or later.